# Annotated script: silencing Claude in a channel known only by its Slack IDs

This Python script uses the Claude Tag API (beta, Claude Enterprise organizations only), which edits the settings for Claude in Slack. It starts from Slack's IDs and ends with Claude turned off in one channel. It needs an Enterprise Admin API key in `ANTHROPIC_API_KEY`.

```python
import anthropic

client = anthropic.Anthropic()

page = client.beta.organization.claude_tag.slack_channels.list(  # (1)
    slack_workspace_id="T01ABCD2EFG",
    slack_channel_id="C05HJKL6MNP",
)

if not page.data:  # (2)
    raise SystemExit("No matching channel")

channel_id = page.data[0].id  # (3)

channel = client.beta.organization.claude_tag.slack_channels.update(  # (4)
    channel_id,
    settings={"enabled": False},
)

print(channel.settings.enabled)  # (5)
```

1. The first call is a lookup. It filters the channel list by the workspace and channel IDs that Slack assigned.
2. Nothing came back, so the script stops. Setting up the channel gives it an ID. An organization on a Slack Enterprise Grid should first look for the channel under the Grid's ID.
3. Each item in `page.data` has an `id` that starts with `slch_`. Store it, because the update call is addressed to it.
4. The `settings` dictionary holds only what should change. A value of `False` for `enabled` turns Claude off here, and the channel's other settings stay as they were. In C# and Go the field is spelled `Enabled`.
5. The update returns the channel, and this line prints the value that is now stored. The object lists only the settings that the channel itself stores. A model or instructions that come from the workspace or the organization's Slack defaults won't be in it, so a missing field doesn't show that no value applies.